**Polling or notifications: choosing how an MCP client tracks a task**

With MCP Tasks, a Model Context Protocol server can hand back a task, a durable handle for long-running work, and the client then has two ways to follow it.

**First, confirm that Tasks is available.** Tasks is an extension to the core MCP specification, defined in the modelcontextprotocol/ext-tasks repository on GitHub and negotiated through the standard MCP extension negotiation mechanism. Host support varies by client, and both client and server must opt in explicitly.

**Choose polling as the baseline.** Polling is the default. The client calls `tasks/get` with the `taskId` it received, respects the `pollIntervalMs` value, and repeats until the task reaches a terminal status. This is the method to use when the server does not support task notifications.

**Choose notifications when the server offers them.** A server can push status updates with `notifications/tasks`. The client opts in to them through the `subscriptions/listen` mechanism. Every notification contains the full task state, so the client needs no follow-up `tasks/get` round-trip to learn what changed. Where the server supports these notifications, a client can rely on them in place of polling.

| Situation | Method |
| - | - |
| Server does not support task notifications | Poll with `tasks/get` |
| Server supports them and the client opted in | Rely on `notifications/tasks` |

**Know when to stop.** The end condition is the same for both methods. The statuses `completed`, `failed`, and `cancelled` are terminal, and a task that has reached one of them keeps that state, so there is nothing further to track.